**Turning on the Claude Code sandbox from the Enterprise Admin Console**

Copying `sandbox` settings from `managed-settings.json` into the Enterprise Admin Console's JSON isn't enough to switch on the Claude Code sandbox, because those JSON settings have no power to enable it. An admin who wants the sandbox, along with the hosts it permits, has to enter a list of hosts in a console field, and that list must not contain `*`. The field is on the **Capabilities** page and is named **Allowed egress hosts**.